# Worked example: finding a custom tool call's ID and answering it (Claude Managed Agents, TypeScript)

An agent in a Claude Managed Agents session has a custom tool named `run_tests`, which the client executes. This example traces how the call's event ID links the agent's request to the client's reply, using the beta session methods in `@anthropic-ai/sdk`.

First, poll the session. `events.list` takes the session ID, and the events are in the `data` property of the response:

```typescript
const events = await client.beta.sessions.events.list(session.id);
for (const event of events.data) {
  console.log(`${event.type}: ${event.id}`);
}
```

Suppose one printed line is this:

```
agent.custom_tool_use: sevt_abc123
```

That event is the tool call, and `sevt_abc123` is the identifier that a reply must quote. Before replying, check the event's `evaluated_permission`.

Assume it is `allow`. The client runs the test suite, which passes, and sends the output as a `user.custom_tool_result` event. The ID from the listing goes in `custom_tool_use_id`, and the output goes in `content`, an array of blocks:

```typescript
await client.beta.sessions.events.send(session.id, {
  events: [{
    type: "user.custom_tool_result",
    custom_tool_use_id: "sevt_abc123",
    content: [{ type: "text", text: "All 42 tests passed." }],
  }],
});
```

Had the permission been `deny`, the example would end at the check. The client would leave the tests unrun and send no result, since the server supplies the answer to a denied call. With `ask`, a `user.tool_confirmation` would come first, quoting the same `sevt_abc123` in its `tool_use_id` field, and the tests would run only after an approval.